**Where per-request data goes in commerce-agents**

Data that changes from one request to the next is kept out of the static prompt in the anthropics/commerce-agents shopping and merchant agents. It travels in a fenced system message that follows the user's message, while `tools[]` and the static prompt stay byte-identical across turns and history is only appended to. Models earlier than 5.5 run another loop, covered by "Earlier models" in `docs/deployment.md`. All of this is one of the design rules listed in the repository's CLAUDE.md.